How the parts of a total shift over time is best shown with a stacked area chart, or with a 100% stacked bar if proportion is what matters. A plain part-to-whole breakdown suits a stacked bar chart, and it can also be drawn as a waffle chart or, where the data is hierarchical, as a treemap. This is the composition guidance given by the data-visualization skill, which belongs to the Data Analyst plugin in Anthropic's GitHub repository anthropics/knowledge-work-plugins.